After a private key leaked, the operators of a fleet-maintenance agent published a fresh key set and restarted their servers. They considered the incident closed, although a parts supplier's gateway was still working from a copy of the old keys.

With agent identity on self-hosted Claude Managed Agents, fixing your own servers covers only part of a leak. Receivers, the MCP servers or gateways that check your agents' signed tokens, accept the leaked key until they get the new key set. The operators need each receiver's owner to do three things:

1. Fetch or paste the new key set now.
2. Confirm that every instance of the receiver dropped the leaked key.
3. Then revoke each session or credential that was issued for your tokens.

For the supplier, that means confirming the drop on all gateway instances before revoking.